A script that tests an MCP gateway for self-hosted Claude Managed Agents can tell the outcome from the exit code: `1` marks a failed run and `0` a passing one. On failure, the explanation appears on a line beginning `check-gateway:`. On success, a line beginning `check-gateway: PASS` follows the per-request lines, each of which shows how the gateway answered one request. This output comes from `cma-server check-gateway`, which sends the gateway both valid and invalid signed agent tokens.